**Four misconceptions about administering a Claude Platform organization**

**"Archiving a workspace is a soft delete that can be rolled back."** A workspace is a compartment of an organization, and creating one is simple with Admin API credentials. Archiving is just as short in the Anthropic Python SDK, but it is final:

```python
import anthropic

client = anthropic.Anthropic()

created = client.organization.workspaces.create(name="Production")
print(created.id, created.name)

archived = client.organization.workspaces.archive("wrkspc_01JwQvzr7rXLA5AGx3HKfFUJ")
print(archived.id, archived.archived_at)
```

The archive call cannot be undone. All Developer API keys created for the workspace are archived within seconds, and organization-scoped keys can no longer operate in it. Historical data is kept for reporting.

**"Any organization-scoped key has admin power."** A personal key or a service account key scoped to the organization is accepted by the Admin API workspace endpoints. What it can do there is bounded by the permissions of the user or service account that owns it. Scope determines whether the key is usable on those endpoints at all, and a key scoped to one workspace is not.

**"An API key can manage everything, MCP tunnels included."** MCP tunnels are handled differently. Managing them calls for an access token that carries the `workspace:manage_tunnels` scope, and that token comes from Workload Identity Federation. An API key is not used for this.

**"Each workspace gets ten tunnels."** A tunnel is created in a particular workspace, but the ceiling of 10 active tunnels is counted across the whole organization. The mistake is easy to make because the Claude Console's **MCP tunnels** list and the Claude Managed Agents MCP server picker display only tunnels from the workspace currently selected. Tunnels elsewhere use up the allowance while staying out of view.